A wedding-planning chat product serves one set of customers through Claude Platform on AWS and another through Amazon Bedrock. The team wants to stop resending whole conversations on every turn and asks whether one approach can work in both places.

The matching feature is message threads, a Messages API beta in which the API keeps the conversation on the server and later requests carry only the new messages. It uses the `message-threads-2026-08-12` beta header.

At the beta launch on November 2, 2026, message threads were available on four platforms: the Claude API, Claude Platform on AWS, Claude Models on Google Cloud (Anthropic managed), and Claude in Microsoft Foundry. Amazon Bedrock was not on that list, and neither was Claude Models on Google Cloud (Google managed). The team can adopt threads for Claude Platform on AWS and keep sending full conversations on Amazon Bedrock.